# Code review: a ticket lookup tool in a Claude Code mod

Submitted JavaScript, from a plugin named `my-mod`:

```javascript
on('session.start', async ($, e, next) => {
  await $.tool.register({
    name: 'ticket',
    description: 'Tickets',
    inputSchema: { type: 'object', properties: { id: { type: 'string' } }, required: ['id'] },
  })
  return next(e)
})

on('tool.call', { tool: 'ticket' }, async ($, e) => {
  const response = await $.http.fetch('https://tickets.example.com/api/' + encodeURIComponent(e.id))
  if (response.ok) return { result: response.text }
})
```

**Matcher uses the short name.** Claude sees the tool as `mcp__`, the plugin's name, two underscores and the registered name. The `tool.call` filter has to be that full name, `mcp__my-mod__ticket`.

**Description is too thin.** Claude decides when to call a tool from its `description`. Use `Look up a ticket by its id and return its title and status`.

**Failure path returns nothing.** Claude reads `result` as the tool's result, so return one on an error status as well and Claude learns that the lookup failed.

**Schema and arguments are correct.** `inputSchema` is JSON Schema requiring one string, `id`, and tool arguments arrive as fields of `e`, so `e.id` is right.

**Optional: upfront loading.** When MCP tool search defers this tool, Claude has only its name until it searches for it. If Claude should consider the tool on every turn, add `isDeferred: false` to the registration. That needs Claude Code v2.1.293 or later; older versions ignore the field.

Revised handler:

```javascript
on('tool.call', { tool: 'mcp__my-mod__ticket' }, async ($, e) => {
  const response = await $.http.fetch('https://tickets.example.com/api/' + encodeURIComponent(e.id))
  return { result: response.ok ? response.text : 'Lookup failed with status ' + response.status }
})
```